Materials and manufacturing are grouped together as product costs when Claude models a company's cost of revenue in Excel. Shipping and logistics, service delivery costs and other direct costs are the remaining three components. This four-part breakdown of cost of goods sold (COGS) opens Step 3, Model Operating Expenses, of the Task 2 financial modeling workflow in the initiating-coverage skill, part of the equity-research plugin in Anthropic's `anthropics/financial-services` repository.